An engineer choosing a model for an agent that takes many steps per request asks whether to favor quality, latency or price. Runway faced that question for Runway Agent, which turns a brief into a finished piece, and concluded it needed all three. Directing a video is a long chain of decisions, and a miss at any step breaks the piece, so the reasoning layer had to be capable, fast and affordable at once. For that reason Runway chose Claude Sonnet 5.5 as the default. "Claude balances intelligence, speed and cost very strongly," said Anthony Maggio, Runway's Chief Product Officer, in Anthropic's case study. "That matters a lot when an agent runs dozens of steps for every brief, for every user."